Organization instructions and individual user instructions are the two levels of instructions that Claude supports. Owners and Primary Owners on Team and Enterprise plans set organization instructions, which cover all people in the organization in chat, Claude Cowork, and Claude Code. Each user sets their own individual instructions, which affect only that person's conversations. Only that user can view or edit them.